**A friend at another company sent me their `skill_…` ID. Can I call it?**

*They built a nice report-formatting Agent Skill and I'd love to try it from my own Claude API workspace.*

The ID alone won't give you access. A custom Agent Skill, a folder of instructions, scripts, and resources that a developer uploads, is private to the workspace it belongs to, and your workspace is a different one. To get that behavior, you would upload a custom Skill of your own through the Skills API and use the ID generated for it.

Anthropic's pre-built Agent Skills work the opposite way: `pptx`, `xlsx`, `docx`, and `pdf` are available to all users, so both you and your friend can reference them with `type` set to `anthropic`.